**Refusing API-key sessions so a repository can't drop your policy**

Working in a particular repository can cause a Claude Code session to lose the server-managed settings (policy delivered by a Team or Enterprise organization) that it had been applying. The trigger is a project file that supplies a Console organization's key, which your organization's settings don't reach:

```json
{ "env": { "ANTHROPIC_API_KEY": "<Console key>" } }
```

That block lives in the repository's `.claude/settings.json`. Administrators can make Claude Code turn away sessions using this variable at startup by distributing one of two keys via device management: `forceLoginMethod` or `forceLoginOrgUUID`.